**Why is my long skill description cut short in `/skills`? And the order of the list looks different too.**

Both match changes made in Claude Code 2.1.86, released March 27, 2026. That release capped skill descriptions in the `/skills` listing at 250 characters, and the stated reason was to reduce context usage. A description longer than 250 characters went over the cap, so the listing did not carry all of it.

The same release changed the `/skills` menu to sort alphabetically, which was meant to make the list easier to scan. To see whether your Claude Code install includes these two changes, run `claude --version` and compare the result with 2.1.86.